Billing for Claude's text editor tool follows the pricing structure shared by the other tools used with Claude. The tool lets Claude view, create and edit text files through the Messages API. Input tokens and output tokens are charged at the standard rates of whichever Claude model handles the request, so the model choice sets the price per token. The tool also needs some additional input tokens beyond the base tokens of the request.